**Which method for guessing Claude prompt-cache hit rate when token usage was never recorded?**

Let the data you do have decide. With request timestamps, simulate a TTL walk, where TTL is the cache entry's time to live: sort the timestamps and count a hit each time the gap to the previous request is at most the TTL. With nothing but aggregate volume, assume Poisson arrivals and use hit rate ~ `1 - e^(-lambda·TTL)`, lambda being requests per second. Both are better than the tempting shortcut of comparing the average gap between requests to the TTL. An average says nothing about burstiness, and whether requests cluster together or spread out is what decides if the cache entry is still alive.